While reviewing a pull request for a newsroom's fact-checking tool, a junior developer spots a dated string, `managed-agents-2026-04-01`, attached to outgoing requests. It looks like leftover debugging, and she proposes deleting it.

The string should stay, because it is a beta header. On Claude Platform, beta headers are how an application gains access to experimental features and new model capabilities ahead of their arrival in the standard API. The tool relies on one such feature, Claude Managed Agents, which runs an agent in sessions that each have an isolated sandbox. Managed Agents is in beta on the Claude API, Claude Platform on AWS, and Claude Models on Google Cloud (Anthropic managed), and this header is the one it requires.

A useful change to the pull request is a comment explaining that the value enables the Managed Agents beta.